A graduate student in ecology is preparing figures for a journal submission. After installing the Data Analyst plugin (`data`) from Anthropic's knowledge-work-plugins repository, he opens the data-visualization skill's file to learn which tasks it is intended for.

The frontmatter, the metadata block at the top of `SKILL.md`, answers this. Its description lists four occasions: building charts, choosing the right chart type for a dataset, creating publication-quality figures, and applying design principles like accessibility and color theory. His journal figures fall under the third. The same block marks the skill with `user-invocable: false`.

```
---
name: data-visualization
description: Create effective data visualizations with Python (matplotlib, seaborn, plotly). Use when building charts, choosing the right chart type for a dataset, creating publication-quality figures, or applying design principles like accessibility and color theory.
user-invocable: false
---
```